**Q: Which mistake hurts more in a Claude model × effort cost search: wrongly rejecting a configuration or wrongly accepting one?**

Wrongly accepting one. A lucky pass over the quality floor makes that cell the incumbent and sets the cost ceiling c*, which can prune the true winner. Later steps don't expose the error: a lower tier failing says nothing about whether the pass above it was real, and the final confirmation run catches it only after the pruned cells are gone.

A false fail is cheaper, since it only sends the walk one cell right, to higher effort. Guard against both by rerunning passes and fails that land within your eval's noise bar of the floor.